Gate 3, mechanism, asks whether a change to a Claude-powered app worked for the reason its proposer predicted. In an eval-driven cost-reduction search, the predicted mechanism must be visible in the measurements themselves. A prompt edit proposed with the claim "this edit removes duplicate lookups" has to produce fewer tool calls; a lower bill alone does not satisfy the gate. Quality band and cost margin are the other two gates, and adoption needs all three.